**Where a customer sees what a linked app spends**

About a minute after a Claude Platform OAuth app bills a request to a customer through Linked billing (beta, Claude API), the customer can see the app's spend this month measured against their cap. The app's cost and usage figures for the month arrive more slowly, every few hours. Viewing either requires the Admin or Billing role in the customer's organization. Both sets of numbers appear in the Claude Console on the customer's Linked platforms page.